**Claude Sonnet 5.5 prompt costs after a mid-conversation change**

For Claude Sonnet 5.5, Anthropic's October 2026 Messages API test priced the prompt side of one request on a cached conversation of about 101,000 tokens. At list prices, a system prompt edit came to $0.25 USD and a top-level effort change to $0.20 USD. A mid-conversation system message and a per-message effort change each came to $0.010 USD. The system prompt edit can get a 400 error on the Claude API when the request sends an earlier thinking block back.